Two engineers at a car-sharing company split the work of scripting their Claude storage setup in Ruby. One wrote the script, and the other offered to supply a token from her own account, which has no admin role. They want to know whose credential the script should carry.

The script manages customer-owned storage, the part of Enterprise Frontier Safeguards (EFS, in beta) that keeps a workspace's Sealed Safety Data in a bucket in your own cloud account. Its calls go to the Admin API, which sets two conditions on each request. The credential must be an access token with the `org:admin` scope, and the account behind that token must have the admin role. Her token misses the second condition, so someone with the admin role has to provide one. The same pair of requirements applies in the Java, PHP and Rust SDKs.